Progress updates, Claude's notes between tool calls, are in beta on the Claude API, Amazon Bedrock, Amazon Bedrock (bedrock-runtime), Claude Platform on AWS, Claude Models on Google Cloud in both Anthropic managed and Google managed forms, and Microsoft Foundry. Amazon Bedrock (bedrock-runtime) has its own placement for the beta, the `anthropic_beta` array in the request body, shown here as a JSON fragment:

```json
"anthropic_beta": ["thinking-display-updates-2026-08-18"]
```